The unattended morning-report run in Anthropic's Claude for Manufacturing plugin is written to ask nobody anything, since no one is there at 4am to answer. An attended run would ask which date range to cover, or which export to use when several are present. The unattended run instead takes the production-day range from the `## Plant context` block and says which it used. The plugin's scheduling document reasons that a run blocked on a question produces nothing, which is worse than a partial report because nobody finds out until the meeting.